A veterinary software startup adds contractors to its Claude Console organization with a small command-line helper that has always authenticated with an ordinary API key. A new teammate, setting up a fresh organization for a second product, copied the helper and wondered whether it would still send invitations.

It can't be counted on. The Claude Platform release notes for January 7, 2027 reported that API keys, by default, could no longer perform sensitive actions in a Claude Console organization, and inviting members is one of those actions. The replacement is an access token, so the helper should authenticate with one. If the same helper still works in the older organization, a likely reason is a compatibility setting that Anthropic turned on for most organizations whose keys had recently performed sensitive actions. An admin should check that setting, because it also lets API keys manage admins.